**Label selector for the tunnel's pods? Need to see if any pre-restart ones are still up. Claude Enterprise MCP tunnel on Helm, mid CA swap.**

Select on `app.kubernetes.io/component=gateway`:

```bash
kubectl -n mcp-tunnel get pods -l app.kubernetes.io/component=gateway
```

This lists the gateway pods for an install that uses the name `mcp-tunnel`. Use it after `kubectl -n mcp-tunnel rollout restart deployment/mcp-tunnel`, and keep waiting until the rollout has ended and the list shows no old pod. Check each cluster separately.

The check applies whether you're replacing a certificate authority (CA) and key you supplied or the CA behind a server certificate you supplied. The tool-call test comes once each install serves the new certificate.